**Q: I only started tracking sales four months ago and summer is coming. What happens when I ask the inventory-planner skill for an order?**

Without a year of history, the inventory-planner skill in Anthropic's Small Business plugin has Claude say how much history it has and ask one question: roughly what multiple applies for the season. With no estimate, it plans on the current rate and adjusts as sales move. If the owner gives a number, Claude uses it and labels the buy list with its origin, as in the skill's example: "Sized at 1.8x current velocity per your estimate, not from history." The label lets the owner recalibrate next quarter, because six weeks later an unlabeled adjusted number is indistinguishable from a computed one.